**Q: Layout aside, what does Anthropic's initiating-coverage template expect of the analysis and the writing itself?**

The usage notes in the initiating-coverage report template, from Anthropic's anthropics/financial-services repository, set four expectations for content. Citations and sources should be included for all data points. The report should always be proofread for accuracy, with particular attention to financial data and calculations. Positive and negative aspects should both be presented, and presented objectively. Finally, under the heading "Specific > Generic", the notes ask for specific data and examples in place of generic statements.